# Questions and Answers: Licensing and Account State in Zoom Phone

Licensing checks recur in the phone reference of the Zoom plugin, a partner-built Claude plugin in the anthropics/knowledge-work-plugins repository. The answers below reflect its guidance.

**What should be known about the account at the outset?**
The reference calls this account posture: Zoom Phone license assigned, user enabled, admin permissions, and site or queue scope. It asks at the same stage for the exact failure, made up of the HTTP status, Zoom's `code` and `message`, the endpoint or event name, and a sample payload.

**Why check the account when the token already works?**
A token can work for some APIs or users while Phone endpoints return "Zoom Phone Has Not Been Enabled" (`2013`/`2031`). The checks are that the Server-to-Server OAuth token request includes `account_id`, that the token is from the expected account, that target users have Zoom Phone entitlement, and that the caller may access account-level Phone resources.

**How can that error be isolated?**
Re-test once with a known-good licensed admin and once with a known-good licensed user.

**Does licensing matter for Smart Embed?**
It is one of several checks. Common Smart Embed complaints are a login that never completes, a widget that loads without working inbound or outbound calls, and inconsistent `zp-make-call` or search-and-match behavior. The reference says to verify licensing prerequisites and Zoom client sign-in state. It also says to confirm an exact match between the approved domain and the runtime origin, to confirm that `origin` is domain-level where required and not path-mismatched, to handle `postMessage` origins strictly, and to validate the event init sequence.